**Q: How does the Anthropic C# SDK decide which exception an HTTP error becomes?**

`AnthropicExceptionFactory` makes the choice by HTTP status. It picks a concrete subclass of `AnthropicApiException`, the type used for non-2xx responses, and works through three tiers.

The first tier is a set of specific types:

- `AnthropicBadRequestException`
- `AnthropicUnauthorizedException`
- `AnthropicForbiddenException`
- `AnthropicNotFoundException`
- `AnthropicUnprocessableEntityException`
- `AnthropicRateLimitException`

If the status matches none of these, the factory falls back to `Anthropic4xxException` or `Anthropic5xxException`. If neither of those applies, it uses `AnthropicUnexpectedStatusCodeException`. Contributors to the repository are asked to leave HTTP-status mapping to this factory in new code.